**Q: I'm new to administering Claude Code. What controls do I get over where people find and install plugins?**

These four marketplace keys are read only from managed settings, the policy your organization deploys:

- `strictKnownMarketplaces` controls which plugin marketplace sources users can add and install plugins from.
- `blockedMarketplaces` is a blocklist of marketplace sources.
- `pluginSuggestionMarketplaces` names the marketplaces whose plugins Claude Code may suggest to users in the terminal.
- `pluginTrustMessage` is a custom message appended to the plugin trust warning.

The first two restrict sources, the third governs suggestions, and the last adds your own wording to the existing warning. None of them has any effect when placed in a user or project settings file.